**SDK names for `ports`, `methods`, `path_patterns`, and `match` in Claude Tag**

`ports`, `methods`, and `path_patterns` are the fields of `match` that must accompany a new `action` when a Claude Tag domain entry switches between allow and block. Several Anthropic SDKs spell them differently:

| Field | SDK names |
| --- | --- |
| `match` | `Match` (C#, Go), `request_match` (Rust) |
| `ports` | `Ports` (C#, Go) |
| `methods` | `Methods` (C#, Go), `http_methods` (Ruby) |
| `path_patterns` | `pathPatterns` (Java, PHP), `PathPatterns` (C#, Go) |

Leaving the three fields out of such an update returns `400` with no error code. The Claude Tag API is in beta for Claude Enterprise organizations only.